**Some turns in my long Claude conversations add a lot of blocks at once. Can I wait and add an extra cache breakpoint only once a big jump happens?**

Add it from the start. Claude's prompt caching searches backward from each breakpoint (a block marked with `cache_control`) through at most 20 positions, and it can match only entries that earlier requests already wrote. A breakpoint added late helps only if such an entry falls inside its window.

When your conversation might carry the breakpoint 20 or more blocks beyond the last write, set a second breakpoint closer to that position from the beginning. A write then accumulates there ahead of the request that needs it. You have up to 4 breakpoints per request to work with.